**Exercises: matching a Claude API problem to a claude-api skill workflow**

The claude-api skill includes the subcommands `cost-optimize`, `prompt-audit` and `latency-optimize`. Answer each exercise before reading the solution.

**1.** A team suspects that its tool descriptions and skills need review, and wants nothing else examined. Which subcommand fits?

*Solution.* `prompt-audit`. Its reach is the prompt surface alone: prompts, skills and tool descriptions.

**2.** Finance reports that the monthly Claude API bill has doubled, and nobody knows why. Should the team run the prompt audit first and a cost pass afterward?

*Solution.* One command covers both. `/claude-api cost-optimize` examines request shape, caching, loop structure, output, batching, effort and model, and it runs the prompt audit as a sub-lever of input-token hygiene.

**3.** What does that command establish at the start, and what does it hand over at the finish?

*Solution.* It first establishes scope, quality bar and baseline. It ends with two deliverables, the cost profile and the changes.

**4.** A chat product is under budget, but replies arrive too slowly. Which workflow applies?

*Solution.* `latency-optimize`, the sibling workflow for cases where response time is the constraint.

**5.** During a cost pass, an engineer proposes the Claude model with the lowest per-token price for a multi-turn agent. What is missing from the argument?

*Solution.* It omits turn counts and failures. A pricier model that completes the job in fewer turns can cost less overall. When a cheaper model fails, its tokens are billed anyway, the retry is billed on top, and the failure may cost more downstream.